# Decision guide: what to do with linked banks when you leave Personal Finance

Personal Finance, in beta on Claude's Pro, Max, and Ultra plans in the US, gives Claude read-only access to bank accounts linked through Plaid. Whether you must unlink those banks yourself depends on how you're leaving.

| Your situation | What happens | What to do |
|---|---|---|
| You keep your plan but are done with the feature | You unlink the banks yourself. | Open your linked accounts and select "Unlink all banks." This resets the dashboard permanently. You can also disconnect Claude at my.plaid.com. |
| Your paid plan is ending for good | You can't open Personal Finance, and Claude can't read your accounts in chats, but the banks stay linked. | Unlink them before the plan ends. |
| You expect to subscribe again | Your banks and dashboard are as you left them. | Sign in again if a bank asks. |
| You're moving to a Team or Enterprise organization | Claude unlinks your banks when you start the move. | Nothing is required. |
| You're deleting your Claude account | Claude unlinks your banks automatically after the deletion is processed. | Nothing is required. |

**If your plan has already ended**

The Personal Finance page is closed to you at this point, so use the connector list on the web.

1. Click "Customize" in the sidebar. Some accounts show "Plugins" instead.
2. Click "Connectors."
3. Open "Plaid," click the button whose label starts with "Unlink," and confirm.

When "Plaid" is absent from the list, disconnect Claude at my.plaid.com or contact Support.